Zero tooling cost has to be in writing before the claude-for-manufacturing plugin records it: the supplier must have said no tooling is needed, and the words are quoted in `tooling_note`. Whether tooling was folded into the piece price is tracked by `tooling_in_unit_price`, true if so and null if the bid is silent. The eventual owner, as the supplier described it, goes in `tooling_ownership`. The one-time tooling or NRE amount itself is the field that the supplier-bid contract names `tooling_price`.